# How to handle the user's side of a chat interface (Claude Agent SDK for TypeScript)

These steps apply to a chat host on version 0.3.349 or later.

**Step 1: Send typed words as a user message.** Do not carry them in `classifierContext` alone. As the description updated in 0.3.347 explains, the API's own auto mode check never receives `classifierContext`.

**Step 2: Follow a `replied_in_chat` answer with the actual message.** AskUserQuestion presents the user with a card of picks, and an answer can be marked `replied_in_chat`. Version 0.3.348 made such answers wait as long as 10 seconds for the user's message before Claude responds. Version 0.3.349 changed the handling again: Claude is told to wait for the message, and until it arrives auto mode ignores whatever was picked on the card.

**Step 3: Read uploads in the prompt hook.** `UserPromptSubmitHookInput` gained `attachments` in 0.3.348. It lists the images and documents that accompanied the prompt, and each image comes with a file path.

**Step 4: Decide how often to show suggestions.** Version 0.3.349 made `promptSuggestions` send fewer suggestions once 8 turns in a row have passed with no action by the user. If your layout expects a suggestion after every turn, set this variable:

```sh
CLAUDE_CODE_ENABLE_PROMPT_SUGGESTION=true
```

Without it, build the interface so that a turn with no suggestion looks normal.